**Q: I'm new to Claude Code and keep seeing the word "skill". What is one, and where do I put my own?**

The claude-code-setup plugin in Anthropic's anthropics/claude-plugins-official repository contains a skill called claude-automation-recommender, and that skill's skills reference file gives a short definition: skills are packaged expertise with workflows, reference materials and best practices. In other words, a skill gathers instructions and supporting material for a kind of task in one place.

For a skill that belongs to one project, make a folder named after the skill under `.claude/skills/` and put a `SKILL.md` file inside it:

```
.claude/skills/<name>/SKILL.md
```

Replace `<name>` with your skill's name, so a skill called my-skill lives at `.claude/skills/my-skill/SKILL.md`.